**Preparing a picture for a Claude 3-era model**

A developer with a JPEG, PNG, GIF or WebP file had an image in a format that Claude accepted, since those four were the supported ones. The image traveled inside the Claude API request itself, and it had to be encoded first. Anthropic's Claude Cookbook guide "Retrieval augmented generation" (July 2, 2024), whose evaluation set covers Claude 3-era models, gives the required encoding as base64.